`CMA_INFERENCE__FOUNDRY__RESOURCE` and `CMA_INFERENCE__FOUNDRY__BASE_URL` are the variables for two `foundry`-only settings of a self-hosted Claude Managed Agents server, and only one of the two may be set. The first, `inference.foundry.resource`, is the Foundry resource's name, which fills the default address `https://<resource>.services.ai.azure.com/anthropic`. The second, `inference.foundry.base_url`, is a different address for the resource, such as a proxy. That URL ends in `/anthropic`.